**Am I right that prospects I find with Claude through Apollo.io can be saved rather than just displayed in the chat?**

Yes. With the Apollo.io connector for Claude, users can save people as contacts and companies as accounts, and organize them in lists. The two terms mark the kind of record: a contact is a saved person, and an account is a saved company. Apollo's listing in the Claude marketplace presents saving as the step that follows surfacing hiring, funding, and headcount-growth signals. A user who has found promising companies and the people who work there can keep the companies as accounts, keep the people as contacts, and group them in a list.